**Log limits and dropped capabilities in the MCP tunnel stack**

A security reviewer reading the Docker Compose file of a Claude Enterprise MCP tunnel finds identical restrictions on the proxy, the tunnel client and the setup service. Logs are bounded by `max-size: "10m"` and `max-file: "3"`. `cap_drop` lists `ALL`, `read_only` is `true`, `no-new-privileges:true` is set, and the user is `65532:65532`. The organization still has to adapt this reference deployment to its own security requirements. All of these values are written once, in the block named `x-hardening` with the anchor `&hardening`, and each service merges it with `<<: *hardening`.